**Inherited a service that calls an older Claude model. How do I check whether it's still supported?** *The previous owner left no notes, and I assumed only the newest models have their status published.*

Status is published for all of them. The Model deprecations page in the Claude Platform docs, at platform.claude.com/docs/en/about-claude/model-deprecations, lists the lifecycle status and the retirement commitment for every Claude model. Look up the model your service uses there. Older models might still be available, and a retired model may remain on other cloud platforms: Claude Sonnet 4.5, for example, is retired except on Amazon Bedrock (bedrock-runtime). Where possible, default to the latest models, and use the Migration guides when you move.